**Q: Claude decides it needs a tool that lives on my MCP server. What happens next? Does Claude run my tool's code itself?**

Your server runs it. With the Model Context Protocol (MCP), the sequence goes like this when Claude needs a tool that an MCP server provides:

1. The MCP client sends the server a "Call Tool Request" message.
2. The server processes that request and runs the tool.
3. The server replies with a "Call Tool Result" message, which contains the tool's output.

Both are JSON messages, as is all MCP communication. The client is the party that sends the request, and the server is the party that executes the tool and reports what it produced.